The `/add-commerce-flow` command in the commerce-builder Claude Code plugin (anthropics/commerce-agents) sets general rules for the starter eval cases it has Claude write. Cases use real ids from the user's catalog. Each refusal case has a matching case the agent must serve. A case the project cannot support yet gets a skip reason. Hostile listings come from an eval-time overlay or a fake backend, as described in the plugin's commerce-evals skill.